Headline numbers, the citations that anchor them, figures, and tables that ground a load-bearing step are protected even when part of a trial forecast report is over its word ceiling and must be cut down to it. The savings come from elsewhere: removing background and restatements, trimming tables to their load-bearing rows, and folding into a single short subsection those subsections whose parameters shift the estimate by under roughly 2 percentage points. Claude is given these cutting rules in `copyedit_section.md`, the copy-editing prompt of Anthropic's Clinical Trial Forecast skill.